A dental hygienist has just linked his financial accounts to Claude and is looking at an empty message box. He plans to move to a bigger apartment next year and doesn't know what would be useful to ask first.

The accounts he linked are with OnePay, and the OnePay listing in the Claude marketplace suggests three kinds of task. A user might be reviewing last month's budget, analyzing a category of spending, or saving up for a next milestone. For any of these, the listing says, OnePay gives Claude real-time access to the user's data so the user can review their financial life in one place.

He can turn each suggestion into a question. He might ask Claude to go over last month's budget, then to look at one spending category such as restaurants, and then raise the move as the milestone he is saving for.